A channel rule in Claude Tag attaches an access bundle to every Slack channel whose name matches a pattern, and it can also pick the self-hosted environment where Claude runs. With an environment on a rule for `inc-*`, new sessions in incident channels can start on runners inside your network, and channels outside the pattern keep whatever environment they were already using. Setting or changing the environment on a rule is restricted to an Owner of your Claude organization.